Diego coordinates volunteers for a food bank. He has only a meeting number, and he wants the charity's internal page to show the title, start time and joining link. The meeting dashboard example in the Zoom plugin, part of the anthropics/knowledge-work-plugins repository, shows the lookup. It obtains an access token, then sends a GET request for that meeting ID:

```javascript
const response = await axios.get(
  `https://api.zoom.us/v2/meetings/${meetingId}`,
  { headers: { 'Authorization': `Bearer ${token}` } }
);
```

The token goes after `Bearer` in the `Authorization` header. The example's route does not pass Zoom's whole response to the caller. It picks five fields: `id`, `topic`, `start_time`, `join_url` and `host_email`. For Diego's page, `topic` gives the title, `start_time` gives the time and `join_url` gives the link.